**Our MCP group is sponsored and I volunteered to write the charter. Do I start from a blank page?**

There is a template to start from. In the `modelcontextprotocol/modelcontextprotocol` repository on GitHub, copy `.github/CHARTER_TEMPLATE.mdx` into your charter file, then replace the placeholders with your group's details. Every Model Context Protocol (MCP) working group and interest group has to follow that template.

Your charter file is `docs/community/working-groups/<name>.mdx` for a working group, or `docs/community/interest-groups/<name>.mdx` for an interest group. Be careful with the template's `{/* */}` guidance comments: delete them or leave them as written. HTML comments break the MDX build, and `npm run format` corrupts a `{/* */}` comment that spans lines.